**Pull request description: pass the fallback credit token in our Python refusal retry**

*Summary.* When `claude-opus-5-5` refuses a Messages API request, we retry on `claude-opus-4-8`. This change redeems fallback credit (beta), so the tokens that the first model read from its prompt cache are billed at the read price on the retry.

```python
client = anthropic.Anthropic()
messages = [
    {"role": "user", "content": "How do I prevent buffer overflows in C?"}
]


def send(model, messages, token=None):
    return client.beta.messages.create(
        model=model,
        max_tokens=1024,
        cache_control={"type": "ephemeral"},
        messages=messages,
        fallback_credit_token=token or anthropic.omit,
        betas=["fallback-credit-2026-07-01"],
    )


response = send("claude-opus-5-5", messages)
details = response.stop_details
if details and details.type == "refusal":
    token = details.fallback_credit_token
    response = send("claude-opus-4-8", messages, token)
print(response.model)
```

*Notes for reviewers.*

- Both calls share `send` on purpose. The beta `fallback-credit-2026-07-01` has to be on the first request as well as on the retry, and one helper makes it impossible to set it on only one of them.
- The calls use `client.beta.messages.create`, with `cache_control={"type": "ephemeral"}` as a top-level argument.
- `token or anthropic.omit` leaves the parameter out when there is no token, which is always the case on the first call.
- The branch tests `details` before reading `details.type`, and it retries only when the type is `"refusal"`.
- The last line prints the `model` field of whichever response came last.

*Constraints to preserve in later edits.* The retry has to go out within 5 minutes of the refusal, so please don't move it to a job that can wait longer. It must repeat the same request, and its target must be a permitted fallback model.

*Known gap.* Some refusals have no token. The code still retries in that case, and such a retry can run and bill server tools again.